**TRY: a Norwegian communications group and its reasons for adopting Claude Enterprise**

TRY is Norway's largest communications group, according to Anthropic's customer case study "TRY accelerates creative excellence with Claude." It works in advertising and marketing, has 400+ creative professionals, and uses Claude Enterprise. The case study lists its industry as professional services and its location as Europe.

The group has a diverse portfolio. Its companies include TRY Reklame, TRY Råd, TRY Opt, TRY Dig, TRY Design and TRY Studio, among others. The clients these companies serve were increasingly asking for faster turnaround and for more comprehensive deliverables, so TRY needed to deliver higher quality work more efficiently.

Inside the group, proposal writing, research and routine tasks were time-intensive processes that consumed the hours of its creative talent. TRY's culture also shaped what kind of remedy would be acceptable. Because that culture was entrepreneurial, the group needed a solution that would enhance creative autonomy rather than constrain it.

AI was not new to TRY at that point. Kaare Øystein Trædal, CCO at TRY, described the situation before the Claude Enterprise adoption this way: "We were already experimenting with AI tools across the organization, but recognized the need for a more structured, enterprise-wide approach." By his account, the gap was one of structure and reach across the whole organization, since experiments with AI tools were already under way.